On Monday morning, a data engineer named Luis looked for the group of company machines that his team's Claude Code sessions ran on, and the whole group was gone. He remembers its name but not its ID.

The Compliance API activity feed shows such deletions. It records a `claude_code_runner_pool_deleted` activity when a self-hosted runner pool is deleted:

```
GET /v1/compliance/activities?activity_types[]=claude_code_runner_pool_deleted
```

Each entry always has `runner_pool_id`, the pool that was deleted, in a form like "ccpool_01HX...". The `display_name` field holds the pool's display name at deletion time, which is what Luis can search by. That field is optional and may be null, so some entries offer only the ID. In that case he can look up the ID in a `claude_code_runner_pool_created` activity, which pairs `runner_pool_id` with the `display_name` the pool was created with.